**Q: What does the output of StockPilot's reorder-policy skill look like, and does it differ between placing an order and just advising?**

It differs. The skill, in Anthropic's `anthropics/cwc-workshops` repository, defines two forms. When Claude acts, it appends a JSON line to `/mnt/user/sinks/purchase_orders.jsonl`:

```json
{"sku": "SKU-0057", "supplier_id": "SUP-03", "qty": 700, "expedite": true, "reason": "below reorder point; 2.1d cover"}
```

When Claude only recommends and no side effect was requested, it returns a structured `ReorderDecision`:

```json
{"sku": "...", "reorder": true, "qty": 700, "supplier_id": "SUP-03", "expedite": true, "confidence": 0.85, "notes": "..."}
```

Both forms carry `sku`, `supplier_id`, `qty` and `expedite`. The purchase-order line adds `reason`, while the recommendation adds `reorder`, `confidence` and `notes`.